An events company's in-house lawyer is reading a supplier agreement and wants to know who pays, and who runs the defense, if a claim is brought over the supplier's work.

This is the indemnification clause. When she runs /review-contract from Anthropic's legal plugin, in the knowledge-work-plugins repository, the skill has Claude review whether the indemnity is mutual or unilateral and what triggers it: IP infringement, data breach, bodily injury, or breach of reps and warranties. Claude checks whether it is capped; the skill notes it is often subject to the overall liability cap and sometimes uncapped. Procedure is reviewed too, covering notice requirements, the right to control defense and the right to settle. Two further checks are whether the indemnitee (the party being covered) must mitigate and how the indemnity relates to the limitation of liability clause. The analysis is not legal advice.